What began as Omar's short page on export failures now also covers import errors, file formats and scheduled reports. Omar, who handles support for an analytics product, keeps adding to it after each ticket, and readers must scroll a long way to find their case.

The `/kb-article` skill in Anthropic's customer-support plugin, published in the knowledge-work-plugins repository, has a writing practice for knowledge base articles that applies here: "Keep articles focused — one problem, one solution." It adds that an article growing too long should be split. The skill likewise lists an existing article that covers too many topics as a reason to create a new one.

Following that guidance, Omar would leave export failures and their fix on the original page and move each of the other topics into an article of its own.